Yusuf leads the platform team that will support his company's Claude launch. He planned to let people in first and wire up reporting a month later, until he realized that he'd have nothing to show if someone asked about week one.

The Visibility decision in Claude Enterprise covers this. Pluto, the example company in Claude Academy's Claude Enterprise course, feeds the Compliance API into its existing security review, sends telemetry to its observability stack, and reads adoption group by group. The record is on before members are in, so a question from Payments & Trust, Pluto's regulated function, gets evidence instead of an escalation. The group-by-group reads show whether every unit is on track by quarter's end.

Yusuf moves his reporting work ahead of go-live and plans the adoption view per group.